**Code review: a contributor guide that overstates what `.mcp.json` shows in Claude Code**

A pull request adds these lines to a team's contributor guide:

```text
MCP servers for Claude Code
- Every server a session can load is listed in .mcp.json.
- Connectors in the Anthropic Directory are security-audited, so they need no review.
```

**Comment on the first bullet.** Please rewrite this. Claude Code connects to Model Context Protocol (MCP) servers from several places, and `.mcp.json` defines only the project-scoped ones. Checking that file into source control is supported, so keeping it in the repository is fine. It is not a complete inventory, though. Servers at other scopes are configured outside the repository, and so are claude.ai connectors. Plugins can also add servers. A reviewer who reads `.mcp.json` alone can miss all three kinds.

If the goal is to limit which servers run across the organization, the feature for that is managed MCP configuration. Claude Code permissions can be configured for MCP servers as well.

**Comment on the second bullet.** This is incorrect and should be removed. Before a connector is added to the Anthropic Directory (https://claude.ai/directory), Anthropic reviews it against listing criteria. Anthropic does not security-audit or manage any MCP server, and that includes the ones listed there. What Anthropic encourages is writing your own MCP servers or choosing servers from providers you trust.

**Suggested replacement:**

```text
MCP servers for Claude Code
- .mcp.json defines project-scoped servers only. Other scopes, claude.ai
  connectors and plugins can supply more.
- Use servers we wrote or servers from providers we trust. A directory
  listing is not a security audit.
```